**Questions from a .NET team evaluating the Anthropic C# SDK**

*What is it for?*
It lets applications written in C# work with the Claude API conveniently, and it offers integration with `IChatClient`.

*Will it run on our target framework?*
The minimum is .NET Standard 2.0, and later versions are supported. Installation is through NuGet with `dotnet add package Anthropic`.

*An older project of ours already references `Anthropic`. Is it the same library?*
That depends on the version number. At 10 and above, the package is Anthropic's official C# SDK. At 3.X and below, the name belonged to a community SDK built by tryAGI, which is now published as `tryAGI.Anthropic`. To keep using that earlier client, change the package reference to `tryAGI.Anthropic`.

*Can we process output before the response is finished?*
Yes. The SDK's streaming methods hand back an `IAsyncEnumerable` whose items are chunks of the response, available one by one as they arrive. They generally map to SSE (server-sent events) or JSONL (JSON Lines) responses. For messages, the method is `CreateStreaming`:

```csharp
using System;
using Anthropic;
using Anthropic.Models.Messages;

AnthropicClient client = new();

MessageCreateParams parameters = new()
{
    MaxTokens = 1024,
    Messages = [new UserMessageParam { Content = "Hello, Claude" }],
    Model = Model.ClaudeOpus5_6,
};

await foreach (var message in client.Messages.CreateStreaming(parameters))
{
    Console.WriteLine(message);
}
```

*How do we recognize which methods stream?*
Look at the end of the name. Every streaming method carries the `Streaming` suffix, including those that exist only in streaming form.